Yuki leads a mobile app team whose developers let Claude drive a simulator from Claude Desktop while testing screens. She wants to know what was done on which simulated device, and whether each action worked, without watching over anyone's shoulder.

Simulator tool actions in Claude Desktop are recorded by the `host.mobile_simulator.action` telemetry event, part of the Claude Code OpenTelemetry event stream. Its key attributes are `sdk_host.action`, `sdk_host.device_id`, `sdk_host.url`, and `sdk_host.success`.

In her observability backend, Yuki filters for `host.mobile_simulator.action`, groups the results by `sdk_host.device_id` to separate devices, and reads `sdk_host.success` to spot failed actions. The `sdk_host.action` and `sdk_host.url` values tell her what each entry involved.